# The Linear Connector for Claude: Purpose and Scope

The Linear connector is a listing in the Claude marketplace on claude.com, where an "Add to Claude" option accompanies it. Its purpose is to let users manage issues, projects and team workflows in Linear, a project management tool, using natural language. The listing's one-line summary reads "Manage issues, projects & team workflows in Linear".

According to the listing, the connector serves four kinds of work: creating and updating issues, tracking progress, planning cycles and coordinating development tasks. The listing gives the aim of this work as "faster, more efficient workflows".

## The tool set

A tool is one of the named operations that the connector provides, and the listing names 22 of them. They cover issues, issue statuses and labels, comments, cycles, documents, projects, teams, users and documentation search.

Issues account for the largest share. Five tools concern the issues themselves:

- `get_issue`
- `list_issues`
- `create_issue`
- `update_issue`
- `list_my_issues`

Three further tools concern issue statuses and labels:

- `list_issue_statuses`
- `get_issue_status`
- `list_issue_labels`

These two groups together make up eight of the 22 tools. Two of the eight, `create_issue` and `update_issue`, match by name the first kind of work in the listing's description, creating and updating issues. The remaining six begin with `get_` or `list_`, and the other fourteen tools in the connector are spread across comments, cycles, documents, projects, teams, users and documentation search.